Images of up to 2576px / 3.75MP can be used when Claude Opus 4.8 operates a computer, and the capability also works across resolutions below that ceiling. On Claude Platform this capability is named computer use. Claude Opus 4.8 supports it under two identifiers, a tool version called `computer_20251124` and a toolset called `computer_toolset_20260801`.